**Why browser tool arguments show up all at once in a stream**

A developer watching a streamed Claude API response may notice that the arguments for a `navigate` or `left_click` call appear in one piece instead of building up gradually. That is expected for the browser use tool, the client toolset declared as `browser_toolset_20260801`. Every member tool in the set sends its `input` as one complete `input_json_delta`. Incremental fragments aren't produced for these calls, a limitation known as whole-input streaming.